Claude's prompt caching feature, which cuts cost and latency by resuming from cached prompt prefixes, carries stable status on each of these seven platforms:

- Claude API
- Claude Platform on AWS
- Amazon Bedrock
- Amazon Bedrock (bedrock-runtime)
- Microsoft Foundry
- Claude Models on Google Cloud (Anthropic managed)
- Claude Models on Google Cloud (Google managed)